**Reading 403, 404 and 429 from the Compliance API remote session endpoints**

Two read-only endpoints expose remote sessions, such as Cowork sessions in the cloud and Claude Tag sessions from Slack, for eDiscovery exports and data loss prevention (DLP). `GET /v1/compliance/apps/sessions/remote` returns metadata, and `GET /v1/compliance/apps/sessions/remote/{session_id}/messages` returns one transcript. They are limited to Claude Enterprise organizations, and coverage of some products is in beta. Three status codes point to causes worth checking.

**403 Forbidden: look at the key.** An Admin API key, recognizable by its `sk-ant-admin01-` prefix, cannot call either endpoint. Send a Compliance Access Key with the `read:compliance_user_data` scope in the `x-api-key` header. It is the same key and scope that the chat, file, and project endpoints use.

**404 on a transcript: look at `status`.** A session can appear in the list before it has anything to read. While it is being provisioned its `status` is `pending`, and the messages endpoint responds with 404 until provisioning finishes. Ask again after the session has left that state; the remaining values are `active`, `paused`, `archived`, and `failed`. A deleted session is a different matter, because it is never returned at all.

**429 Too Many Requests: consider two limits.** List calls and transcript calls both count toward the rate limit shared across the Compliance API. They also consume a second request budget that exists only for these two endpoints. A job that stays within the shared limit can still use up the second budget, and traffic to other Compliance API endpoints reduces the shared room left for session calls.